**Blocked the built-in server, yet `add_repo` still appears**

An operator of a Claude Code self-hosted environment, a Team and Enterprise public beta, might block Anthropic's `claude-code-remote` server and still find `add_repo`, `check_repo_access`, `list_repos` or `register_repo_root` in new sessions. That outcome is expected with three blocking methods: an `allowedMcpServers` list, the `disableSideloadFlags` setting, and a `managed-mcp.json` file. None of them stops the server's repository tools from loading. With Claude Code v2.1.301 or later, the fix is a `permissions.deny` rule for each of the server's three names:

```json
{"permissions":{"deny":["mcp__Claude_Code_Remote","mcp__claude-code-remote","mcp__bf7c680d-5fdc-5ef4-b4a0-abadb619bf0a"]}}
```